The pull request for an airline-crew handbook assistant has one open comment: "Which agreement does this pre-release storage setup run under? Link it in the README." The developer isn't sure what to cite.

The setup is Enterprise Frontier Safeguards (EFS), which gives eligible organizations Zero Data Retention with Claude's most capable models. EFS is in beta, and it's available under the organization's agreement with Anthropic. Examples of that agreement are the Internal use only terms, the Commercial Terms of Service (https://www.anthropic.com/legal/commercial-terms), and the Service Specific Terms (https://www.anthropic.com/legal/service-specific-terms). The README can state the beta status and point to whichever of these make up the airline's agreement. On the Claude Console route, an Organization Admin accepts the terms from the Programs page once Anthropic has confirmed eligibility.